**Projects toggle is on in the Claude mobile app. Still no alerts from my Claude Code project. Fix?**

Try three things:

1. In the mobile app's **Settings > Notifications**, turn the **Projects** setting off and on again.
2. At claude.ai/code, open the project's **Project settings > Notifications** and set **Phone and web** to **Only when I'm needed**.
3. On your computer, switch to another browser tab or app. Your phone might not be notified while you're using the project there, so moving away lets you be notified of new questions.

The phone notification is for when a thread, the session handling one of the project's tasks, asks you a question. Projects are in public beta on Pro, Max, Ultra, Team, and Enterprise plans.